**Questions and Answers on Using Wealth.com in Claude**

*How does an advisor talk to the Wealth.com plugin?*
In ordinary sentences. The plugin's Claude marketplace listing says it was built for the financial advisor's workflow, where the advisor asks in plain language.

*What are the answers based on?*
The listing states that answers are "grounded in your clients' actual documents and estate data."

*Under whose access does it run?*
Everything happens within the advisory firm's authenticated Wealth.com access, according to the listing.

*What can an advisor ask Claude to do?*
Three example requests are given. Claude can be asked to take the advisor through a client's estate snapshot, which is a view of that client's estate. It can be asked to point out risks and gaps in the planning. It can also be asked to write a draft executive summary that the advisor can carry directly into a meeting with the client.

*Which tools come with the plugin?*
There are nine, listed by name in alphabetical order:

- `find_client`
- `get_clients`
- `get_estate_risks`
- `get_estate_snapshot`
- `get_executive_summary`
- `get_extraction_result`
- `get_lookback_report`
- `list_documents`
- `upload_extract_document`

*Do the tool names relate to the example requests?*
Three of them echo those requests in their wording. `get_estate_snapshot` shares its terms with the snapshot walkthrough, `get_estate_risks` with the flagging of risks, and `get_executive_summary` with the draft for a client meeting.